A homebrewing supply shop gets questions such as "Why did my fermentation stall?", and its Claude support chatbot answers at length. Shoppers see an empty chat window until the whole reply is ready, and the developer has considered asking Claude for shorter answers just to cut the wait.

Streaming is the better fit when responses may be lengthy. With streaming, the answer reaches the customer progressively, so reading begins while the remainder is still being generated. The gain is in perceived response time, meaning how long the wait feels, and that can improve user engagement and satisfaction.

The shop's developer uses the Anthropic Streaming API to support streaming responses, sets up the front end to handle incoming chunks of text, displays each chunk as it arrives, and saves the full response for shoppers who navigate away and return.